**Three tiers compared: isolation in the `market-researcher` template**

In the `market-researcher` managed-agent template from Anthropic's anthropics/financial-services repository, third-party reports and issuer materials count as untrusted. The template handles them with three-tier isolation, giving each tier its own tools and its own connectors to outside data.

| Tier | Touches untrusted docs? | Tools | Connectors |
|---|---|---|---|
| `sector-reader` | Yes | `Read`, `Grep` only | None |
| `comps-spreader` and the orchestrator | No | `Read`, `Grep`, `Glob`, `Agent` | CapIQ, FactSet (read-only) |
| `note-writer` | No | `Read`, `Write`, `Edit` | None |

`sector-reader` is the single tier exposed to untrusted documents, and it has the shortest tool list of the three. What it returns is JSON that is capped in length and validated against a schema.

The middle tier differs from the other two in its access to data services. `comps-spreader` and the orchestrator are the only parts with connectors, which give read-only access to CapIQ and FactSet, and this is also the only tier with `Glob` and `Agent`. Untrusted documents do not reach it.

`note-writer` is labeled the Write-holder, since `Write` and `Edit` appear in its tool list and in no other tier's. It has no connectors and stays away from untrusted documents.

Read across the table, exposure to untrusted documents, connector access and write tools each sit in a different tier. `Read` is the one tool that all three have.